**ModelInfo objects in the List Models response**

ModelInfo is the object type that fills the `data` array returned by the Claude API's List Models endpoint, `GET /v1/models`. Each ModelInfo describes one model. Its `type` is always `"model"`, `id` is the unique model identifier, and `display_name` is a human-readable name. The `capabilities` field holds capability support details and may be null. The other fields include `created_at`, `deprecated_at`, `lifecycle`, `line`, `max_input_tokens`, `max_tokens` and `retires_at`.